**The five steps of a Claude Code LLM gateway rollout**

The LLM gateway rollout for Claude Code takes an administrator through five steps, and each one has a checkpoint:

1. Confirm the gateway routes your models.
2. Issue each developer a credential.
3. Test Claude Code against the gateway.
4. Distribute the base URL and credentials.
5. Verify from a developer machine.

The steps assume the gateway product is already deployed and meets Claude Code's gateway requirements.